**I disabled `subagents.inline_agents` during my move off `coordinator`. Is that enough to keep the agent to my listed agents?**

It's enough only when workflows are off. In Claude Managed Agents (beta), the older `coordinator` type delegates solely to its listed agents. On `multiagent_20261001`, inline agents are ones the agent defines itself, and there are two switches for them. `subagents.inline_agents` covers ordinary delegation. A workflow run doesn't use the roster, so with workflows on you also disable `workflows.inline_agents` and repeat your agents in `workflows.predefined_agents`. In Python:

```python
team = [reviewer.id, test_writer.id]
multiagent = {
    "type": "multiagent_20261001",
    "subagents": {"type": "enabled", "predefined_agents": team,
                  "inline_agents": {"type": "disabled"}},
    "workflows": {"type": "enabled", "predefined_agents": team,
                  "inline_agents": {"type": "disabled"}},
}
```

With `workflows.inline_agents` disabled, that list needs at least one agent. Remember that workflows default to enabled on this type.